256 kB is the size ceiling for the JSON that answers a Safety Case, Anthropic's investigation request in Enterprise Frontier Safeguards (beta). Staying under it isn't enough: a repeated key, anything other than plain JSON, or encryption that differs from the bucket's default also invalidates the upload. So does a field from outside the permitted six, which are `schema_version`, `case_id`, `submitted_at`, `determination`, `policy_categories`, and `verdicts`. The object held to these limits is the response file.